**The `claude-runner` Deployment**

`claude-runner` is the Deployment in the Kubernetes recipe for Claude Code self-hosted runners, which are in public beta on Team and Enterprise plans. It lives in the `claude-runners` namespace with 3 replicas and `terminationGracePeriodSeconds: 90`. The Secret `claude-runner-environment-secret` is mounted read-only at `/etc/claude`, and the container args are:

```yaml
args:
  - self-hosted-runner
  - --environment-secret-file
  - /etc/claude/environment-secret
  - --capacity
  - "4"
  - --base-dir
  - /workspace
```

The manifest sets no CPU or memory `resources`, so add a block sized for the capacity you run.